**`external_storage.failed` fires once per continuing failure**

`external_storage.failed` usually reaches a Claude API organization webhook endpoint (beta) about 15 minutes after the check that a customer-owned storage bucket fails. Later checks don't send it again while the bucket keeps failing. Its counterpart, `external_storage.recovered`, usually comes within minutes of the next daily check that passes. Anthropic runs the check only once a day, so either event can trail the actual change in the bucket by a day or more.